**Testing a workflow change needs a fresh session (Python SDK)**

You update an agent so that it can write multi-agent programs, send another message in the session you already had open, and find nothing has changed. That's expected in the Claude Managed Agents beta: the open session took its copy of the configuration when it was created. Create a new session to pick up the update:

```python
session = client.beta.sessions.create(
    agent=agent.id,
    environment_id=environment.id,
)
```

Turning the feature off follows the same rule. The setting in question is `workflows`, under the `multiagent_20261001` type that Amazon Bedrock doesn't support.